**Q: For next week's stakeholder demo I was going to walk through a slide deck of screenshots. That counts, right?**

Not by the standard in Anthropic's product-management plugin. Its stakeholder-update skill advises demoing the real product whenever possible and states, "Slides are not demos." The skill describes a stakeholder review or demo as a meeting to show progress, gather feedback and build alignment, run in five steps. Context reminds stakeholders of the goal and what they saw last time. The demo shows what was built. Metrics share any early data or feedback. Feedback is structured time for questions and input. Next steps cover what is coming and when the next review will be.